# Design note: inputs, preconditions and outputs of `claude -p --cloud <session-id>`

In Claude Code, `claude -p "your message" --cloud <session-id>` posts a message to a cloud session, which is a session running on cloud infrastructure. This note records what a tool wrapping the command can depend on.

**Preconditions**

* The user has a claude.ai account.
* The organization's `allow_remote_sessions` policy is enabled.
* Claude Code is not configured for Amazon Bedrock, Google Cloud's Agent Platform, or any other third-party provider.
* An LLM gateway set only through `ANTHROPIC_BASE_URL` is not treated as a third-party provider for this check. Gateway users still have to sign in with `claude auth login`.

**Session identifier**

The wrapper needn't normalize what users paste. The CLI takes a bare ID such as `session_...` or `cse_...`, and it takes the `claude.ai/code/<id>` URL with or without its scheme or query string. Users find the ID at claude.ai/code by hovering over the session in the sidebar and choosing **Copy > Session ID** from the **⋯** menu.

**Outputs**

| Situation | What the CLI produces |
| - | - |
| Success, default format | `Sent to cloud session.`, then the session ID and a claude.ai/code link |
| Success, `--output-format json` | `{ok, session_id, url}` |
| Failed send, `--output-format json` | `{ok: false, session_id, error}` |
| Configuration error | Text on stderr, no JSON |

A missing or archived session is an example of a failed send. An unsupported provider or a disabled organization policy is a configuration error.

**Decisions**

The wrapper requests `--output-format json` and captures stderr too, since configuration errors appear only there. It never passes `--output-format stream-json`, which isn't supported with `--cloud <session-id>`.